**Four passes and one failure on the same prompt**

One prompt goes through a Claude-powered app five times during an eval, and four of the runs pass while one fails. Writing down only "pass" or only "fail" would discard the fact that the outcome varied between runs. The record therefore keeps both counts and reads "4 of 5 reps passed". This is the "k of N reps passed" form, used for per-case results whenever more than one rep (repeated run) per prompt has been chosen.